**Hosted on Anthropic (Claude in Microsoft Foundry)**

Hosted on Anthropic is a hosting option for Claude models in Microsoft Foundry, selected when the customer configures the model deployment there. A deployment with this option sends prompts and completions to Anthropic's own infrastructure for inference. The other option is Hosted on Azure. Either can be the deployment behind Claude Desktop on third-party (3P) mode when Microsoft Foundry is the configured provider.